### What type is `ExtraFields`, and what's inside it?

**Question:** My editor autocompletes `message.JSON.ExtraFields` on a Claude API response in Go. I expected a `map[string]any` that I could type-assert. What is it really?

**Answer:** In the Anthropic Go SDK it's a `map[string]respjson.Field`. The keys are property names, and the entries are the response properties that the struct doesn't define, such as undocumented ones. Instead of type-asserting, call `.Raw()` on an entry to get its raw JSON as a string:

```go
// message is a response struct, such as the result of client.Messages.New()
raw := message.JSON.ExtraFields["my_field"].Raw()
fmt.Println(raw)
```

Here `my_field` is a placeholder name. For a property that the struct does define, use its own `JSON` entry, as in `message.JSON.ID.Raw()`.